A branded pitch deck built end to end from comps, precedents and LBO (leveraged buyout) work is the output of the Pitch Agent. Preparing a briefing pack ahead of every client meeting is the job of a second agent, called the Meeting Prep Agent. In Anthropic's Claude for Financial Services repository (`anthropics/financial-services`), these two are listed together under the "Coverage & advisory" function.